**Which geo applies when a request leaves it out**

A request through an Anthropic Workspace may omit the inference geo parameter, and in that case the Workspace's default is used. That default is one of two values, either "global" or "us". To look it up with the Anthropic Terraform provider, read the `anthropic_beta_workspace` data source and take the string at `data_residency.default_inference_geo`, which is read-only.

```hcl
data "anthropic_beta_workspace" "ws" {
  workspace_id = var.workspace_id
}

locals {
  defaults_to_us = data.anthropic_beta_workspace.ws.data_residency.default_inference_geo == "us"
}
```